Over 80 specialized sub-agents, purpose-built agents for development tasks, were available via Claude Code plugins from a GitHub repository curated by engineer Seth Hobson, according to Anthropic's October 9, 2025 plugins announcement. The same announcement pointed to a second community example covering DevOps automation, documentation generation, project management, and testing suites. Those plugins came from the marketplace, or curated plugin collection, of engineer Dan Ávila.